A line cook gets home after a late shift with a simple question about her money, and she would rather ask it in plain language than hunt through account screens. She already uses Claude and wonders whether it can look at her accounts.

If those accounts are with OnePay, there is an integration for this. The Claude marketplace lists OnePay at claude.com/marketplace/plugins/onepay under the line "Get answers about your OnePay accounts from Claude." The listing says that connecting Claude to OnePay helps a user better understand their finances, and that OnePay gives Claude real-time access to the user's data.

To set it up, she opens the listing and selects "Add to Claude," which opens in a new tab. The accounts that the listing names are Banking, Credit Card, Pay Later, Invest, and Crypto.